`ping` is an event type in Claude Messages API streams whose data is `{"type": "ping"}`. It is not confined to the gaps between content blocks and can appear while a block is still open. In Anthropic's web search example with Claude Opus 5.6, one landed inside the first text block, after the `text_delta` " the current weather in New York City for you" and before the `text_delta` ".":

```sse
event: ping
data: {"type": "ping"}
```